**Parameters of Update Federation Issuer**

Update Federation Issuer in the Claude API (`POST /v1/organizations/federation_issuers/{federation_issuer_id}`) partially updates a registered external OIDC identity provider. It has six body parameters, and each is optional and nullable:

- `check_jti`: boolean
- `issuer_url`: string
- `jwks`: JWKSDiscovery, JWKSExplicitURL or JWKSInline
- `jwks_polling_disabled`: boolean, with only `false` accepted
- `max_jwt_lifetime_seconds`: number
- `name`: string

The `anthropic-version` header is an optional string.